To keep things tidy, the author of a grant-application agent put everything under one work folder: files to attach at the top level and fetched forms in a subfolder. Startup now fails with a configuration error.

The agent uses the browser toolset (beta, Anthropic Python and TypeScript SDKs) with a file policy, `BetaLocalFilePolicy` or `BetaNodeFilePolicy` respectively. The policy raises a configuration error when the download directory is an upload root (a directory that uploads may come from), is inside one, or contains one. Separate sibling directories avoid all three cases:

```python
from anthropic.tools.browser import BetaLocalFilePolicy

policy = BetaLocalFilePolicy(
    upload_roots=["/task/uploads"],
    download_dir="/task/downloads",
    expose_download_paths=False,
)
```

The check can miss a symlink. The developer must therefore make sure that no symlink makes the download directory the same as an upload root or puts one of them inside the other.